**Q: The browser toolset inputs are parsed into typed objects, so the SDK already rejects a silly `wait` duration, right?**

No. For `browser_toolset_20260801`, the Anthropic Python SDK checks the types in a member tool's `input` but not the values. A `duration` of the correct type reaches your driver however long it is.

Set the limit in your own code. In `wait` and `hold_key`, raise `ToolError`, imported from `anthropic.tools`, when the `duration` is longer than you support. The model reads the error's text and the run continues. A short fixed phrase saying the duration is too long suits this, since error text is passed along unredacted.